During an interview about unpaid credit card bills, a client mentions that an injury has kept her from working. The student's clinic does no benefits work, and he asks himself whether the remark belongs in the write-up at all. Under the `/legal-clinic:client-intake` skill in Anthropic's legal-clinic plugin (anthropics/claude-for-legal), it does. The skill tells Claude to note every cross-practice-area issue, meaning any issue outside the area the intake is running in, in the case summary, and the reason it gives is that "The student should see it."

Here the summary would record a possible benefits or disability claim alongside the consumer matter. What happens next is not settled by the intake: the clinic may handle the issue, refer it, or do both, and that is the professor's call.